**List Slack Channels (Claude Tag, Anthropic beta API)**

List Slack Channels returns the channels of one Slack workspace that have been set up for Claude Tag, ordered newest first by `created_at`.

```
GET /v1/organizations/claude_tag/slack_channels
```

The result is not a directory of the workspace. Any channel that has not been set up is left out, because Slack is where the full list of a workspace's channels is held. When the organization owns the workspace only through a Slack Enterprise Grid, the request returns 404 until that workspace is set up.